**Taking someone out of a group: which ID comes first**

Tomasz, a backend developer at a logistics company, copied his working "add a person to the group" call, renamed the method, and left the group's ID as the first argument. A teammate flagged it in code review.

The teammate was right. In the beta organization API of the Anthropic TypeScript SDK, `members.list` and `members.add` under `client.beta.organization.rbacGroups` start with the ID of the RBAC (role-based access control) group, but `members.remove` starts with the user ID:

```ts
const removed = await client.beta.organization.rbacGroups.members.remove(userID, { ...params });
```

Here `client` is the SDK client and `params` is the request's parameters object. The call sends DELETE /v1/organizations/rbac_groups/{rbac_group_id}/members/{user_id} and returns a `BetaDeletedRBACGroupMember`. The group ID appears earlier in the URL, yet the positional argument is the person who is leaving the group.